`predefined_agents`, in the Claude Managed Agents subagents configuration, is an optional array naming the predefined (saved) agents that an agent can spawn as session threads. It holds at most 20 entries. Its default is null, and null has the same meaning as an empty list: there are no predefined agents. An entry can be an agent ID string, as in this example with placeholder IDs:

```json
{
  "type": "enabled",
  "predefined_agents": ["<agent-id-1>", "<agent-id-2>"]
}
```